While Claude Code refactors a reporting script, a data analyst switches to a spreadsheet. Twenty minutes later he finds that Claude stopped long ago, either to ask whether it could use a tool or to wait for his next instruction.

Two Notification hook matchers address this, as listed in the hooks reference of the claude-code-setup plugin's claude-automation-recommender skill. A Notification hook runs a command when Claude Code sends a notification, and its matcher selects the type. `permission_prompt` triggers when Claude needs permission for a tool. `idle_prompt` triggers when Claude has been waiting for input for 60+ seconds. This configuration in `.claude/settings.json` plays a sound for the first and shows a desktop message for the second:

```json
{
  "hooks": {
    "Notification": [
      {
        "matcher": "permission_prompt",
        "hooks": [
          {
            "type": "command",
            "command": "afplay /System/Library/Sounds/Ping.aiff"
          }
        ]
      },
      {
        "matcher": "idle_prompt",
        "hooks": [
          {
            "type": "command",
            "command": "osascript -e 'display notification \"Claude is waiting\" with title \"Claude Code\"'"
          }
        ]
      }
    ]
  }
}
```